**Is EFS troubleshooting just a list of error codes?**

*From a developer in week two:* Honestly, I only went looking for troubleshooting help when an API call failed. But a teammate says a setting she expected isn't showing up, with no error at all. Our platform serves customers with Enterprise Frontier Safeguards (EFS). Is her problem covered too?

*Answer:* Yes. Troubleshooting for platforms that serve customers with EFS deals with three kinds of issue, and error codes are only one. The other two are refused changes, where something you tried to change is turned down, and missing controls, which matches your teammate's case. Sort each problem by its symptom first: was a change refused, is a control absent, or did a request return an error code?